Session budget enforcement in Claude Managed Agents works as a pre-request gate. Before each model request, the platform checks whether consumed list cost (the session's usage priced at public list rates) has reached the cap, and pauses the thread if so. The request that crosses the cap is allowed to finish, so through this mechanism the final figure can exceed the cap by at most one model request per running thread. The budget is a bound on new work and does not stop spending at an exact amount.